# Decision guide: is your organization ready for unified Claude?

Unified Claude combines chat and Cowork for Claude Enterprise. The recommended path has four stages: security review, check settings, a small pilot during the review, then the whole organization.

**Do you use zero data retention for Claude Code, the HIPAA-ready configuration, or customer-managed encryption keys?** If so, unified Claude isn't yet available to you.

**Will the security review finish in time?** Compare it with the default-on date and cutoff in your general availability email. If it won't be finished, select **Keep disabled** in Organization settings > Capabilities. Waiting is not a way to delay, because unified Claude turns on by default when admins do nothing.

**Has the review begun?** If not, start now, since it is the longest stage: IT, security and procurement need the admin setup guide and security best practices. If a review of Cowork in the cloud is already underway, it carries over.

**Have you checked settings?** Confirm that Chat and **Cloud code execution and file creation** are on. Review network egress, connectors, sharing, remote control, approvals and Efficient mode.

**Are people prepared?** Before the pilot and before the org-wide rollout, use the pieces of the end-user rollout kit on Claude Academy:
- Send the announcement with the start date and where to ask questions.
- Link the three employee pages: What's changing for you, the Quick-start and the FAQ.
- Give your helpdesk the cheat sheet.
- Name one person on each team who collects feedback.

**Do the starter prompts look like your work?** Swap in prompts that use your own connectors and files, because people adopt faster when examples resemble what they do.